**Decision guide: where to start learning Claude**

The Claude Cookbook guide on retrieval augmented generation (RAG), published July 2, 2024, tested its system with questions about the Claude Documentation. Several of its reference answers describe the learning resources that Anthropic offered at the time. They sort well by goal.

**If you want to try Claude directly.** Two ways to experiment were listed: claude.ai and Anthropic's web Console.

**If you want to explore capabilities interactively.** The two interactive options were the Claude Cookbooks and the Developer Console, which included a prompt generator tool.

**If you want a tutorial on prompt engineering.** Anthropic offered two of them. The GitHub tutorial covered prompt engineering concepts with examples. The Google Sheets tutorial was a lighter-weight version, so it was the choice for someone who wanted the smaller of the two.

**If one prompt for a complex task gives errors or inconsistent results.** The technique to study is prompt chaining, which means breaking a complex task into smaller subtasks. According to the guide's reference answers, chaining improves accuracy and cuts errors and inconsistencies, because each subtask receives Claude's full attention instead of Claude handling everything at once.

| Goal | Option as of July 2024 |
|---|---|
| Experiment | claude.ai, web Console |
| Learn interactively | Claude Cookbooks, Developer Console with prompt generator |
| Follow a tutorial | GitHub tutorial, or the lighter Google Sheets version |
| Reduce errors on a complex task | Chain prompts |